**Quick one: can my sessions cursor loop be pointed at an Admin API list as is?**

Don't count on it. The loop you wrote for Claude Managed Agents (beta) sends `page` and reads `next_page`. Several Admin API endpoints use a different cursor scheme, as do the Claude API's Message Batches and Models endpoints:

| | Most Managed Agents lists | Message Batches, Models, several Admin API endpoints |
|---|---|---|
| Request | `page` | `after_id` / `before_id` |
| Response | `next_page` | `has_more`, `first_id`, `last_id` |

Code that looks for `next_page` won't find it on those endpoints, so they need their own loop. "Several" doesn't mean all, so check the reference page of the specific Admin API endpoint for its exact pagination fields.